**I'm new to this and just want a terminal command. How do I re-enable a disabled Claude API key with curl, and what JSON do I send?**

You send no JSON, because the request to the Claude API's Enable API Key endpoint is a POST with an empty body:

```bash
curl https://api.anthropic.com/v1/organizations/api_keys/$API_KEY_ID/enable \
    -X POST \
    -H 'Content-Length: 0' \
    -H 'anthropic-version: 2026-10-21' \
    -H "Authorization: Bearer $ANTHROPIC_API_KEY"
```

Set `API_KEY_ID` to the ID of the disabled key, and set `ANTHROPIC_API_KEY` to the credential that goes in the `Authorization: Bearer` header. The `Content-Length: 0` header marks the body as empty. The command won't bring back an archived or expired key, and a disabled Admin API key has to be turned back on in the Console.